After his company moved to managed settings, a build engineer asks whether Claude Code now does extra work each time the model uses a tool.

It does, because of `sec-default`, the built-in mod seated on managed machines. The engine raises the permission event `tool.check` only when some loaded plugin hooks it. Since `sec-default` hooks it, every tool call runs the `tool.check` chain (the loaded plugins' hooks on that event, in order) wherever the mod is seated. Before, only a session with such a plugin did so.

One shortcut exists, behind a rollout flag. A `tool.check` on which only the built-in copy's hook could run skips the chain if the check succeeds and no `user`-tier module, the tier of plugins a person installs, is loaded. If the check fails, the chain runs and the plugin's `.catch` sees the failure, unless that copy has been unloaded or replaced meanwhile; then the failure escapes.